`ANTHROPIC_API_KEY` and `CLAUDE_CODE_OAUTH_TOKEN` are the default names of the repository secrets that `/install-github-app` creates when setting up the Claude Code GitHub Action. The first holds an API key, and the second holds a subscription token. Setup asks you to choose between creating a long-lived token with your Claude subscription and pasting in an API key. When Claude Code already has an API key, that question is skipped and the existing key is used.